**Q: MCP well-known fallback: which URL goes first?**

The sub-path one. When an MCP server's 401 response gives no `resource_metadata` URL, the Model Context Protocol (MCP) specification, version 2026-07-28, has the client look for Protected Resource Metadata (the document naming the authorization server) at the path of the MCP endpoint first. For an endpoint at `/mcp`, the request is:

```http
GET /.well-known/oauth-protected-resource/mcp
```

The endpoint's path follows the well-known prefix, so `https://example.com/public/mcp` could host its metadata at `https://example.com/.well-known/oauth-protected-resource/public/mcp`. If the MCP server returns metadata there, it contains the authorization server URL. One exception applies: this sub-path probe is not applicable when the MCP server is hosted at the root.